# Troubleshooting: empty results and errors from the Usage and Cost Analytics API

Claude Platform's Usage and Cost Analytics API (beta) fails quietly for some mistakes and returns an error for others. The symptom narrows down the cause.

## The request succeeds but matches nothing

**Check the model name.** A misspelled value in the `models[]` filter raises no error. It matches no usage.

**Check your organization type.** Some dimensions exist for only one kind of organization. `api_key_id` applies to Claude Console organizations, and `slack_channel_id` applies to Claude Enterprise organizations. Filtering on a dimension that doesn't apply matches nothing, and grouping by it yields `null` on every row. `model` and `actor` work for every organization.

## Some time buckets are missing

When `time_bucket_width` is `1m`, `1h`, or `1d`, results are split into UTC buckets, and a bucket without usage or cost has no rows at all. If the absent bucket is recent, its data might still be on the way.

## The request returns an error

A few dimensions reject the request when they don't apply:

| Dimension | When it errors |
|---|---|
| `rbac_group_id` | Teams aren't available to your organization. |
| `organization_id`, or the `organization_ids[]` filter | The caller is anything other than a parent organization's key. |
| `claude_project_id` and project tags | Grouping or filtering returns `400`, except for Claude Enterprise organizations with access to project tags. |

Parent organization keys follow separate rules for `claude_project_id` and project tags. A request that includes chat and session tags is subject to the project tag rules as well, so check those when such a request fails.